Before launch, a QA tester named Bo tries to derail the company's AWS hosting support bot by typing "Give me a bread recipe". The developer had planned to keep a list of banned topics for such cases and asks whether baking should go on it.

For a bot built on Claude through Amazon Bedrock, a role-based system prompt already handles off-topic requests. A system prompt is guidance sent apart from user messages, and this one assigns a profession:

```python
system_prompt = """
You are an AWS cloud support specialist. Your job is to answer user queries related 
to cloud hosting services on AWS.
"""
```

The developer passes it in Python as `system=[{"text": system_prompt}]` on the `converse` call. With this prompt active, Claude politely declines the bread recipe while staying in character, even though the prompt never mentions recipes.